A trial lawyer remembers that a plant foreman once testified to something like knowing about the leak in spring. He wants that line in his outline, in quotation marks, ready to read back to the foreman.

The deposition-prep skill in Anthropic's litigation-legal plugin (repository anthropics/claude-for-legal) sets a rule for this: "Verbatim quotes from the record must be verbatim." Claude is told never to put quotation marks around words attributed to opposing counsel, the witness, another deponent, the court or any record document unless the exact passage is at hand and can be cited.

The reason lies in how impeachment works, where a witness is confronted with a prior statement. An invented prior statement destroys the impeachment the moment the witness disavows it and the transcript doesn't back the lawyer up. A remembered approximation therefore stays out of quotation marks.